# Decision guide: which Claude Code 2.1.341 feature fits work away from the prompt

Claude Code 2.1.341 (December 9, 2026) touched four ways of working with Claude beyond a single terminal conversation. Match the need to the feature.

**"Claude should look at our repository from Slack but change nothing."**
Use Claude Tag, which is Claude in Slack. The release added a read-only level for github.com repositories in its admin settings. At that level Claude can read the repository but can't push or comment. A later release moved Claude Tag in Slack from beta to general availability on Team and Enterprise plans.

**"My cloud session uses subagents and might restart."**
Use Claude Code on the web. Version 2.1.341 added automatic resuming of subagents after a cloud session restarts, and their permission prompts can still be answered.

**"I want to see how a Remote Control session's commits differ from another branch."**
Open the session's Changes pane at claude.ai/code and choose "Compare against". It compares the session's pushed commits with another GitHub branch, so push before comparing.

**"I want to start a session on one of my computers from the browser."**
For Remote Control at claude.ai/code, the release reordered the choice: the computer comes first, then one of its folders.

**"I'll return to a finished agent later in the day."**
Keep the agents view open. While it is open, finished agents usually stay ready for up to 4 hours, where the earlier limit was one hour.